**Does the memory tool have a role if Claude Haiku 4.5 already tracks its context?**

*Curious whether these overlap. Haiku watches its token budget, so is the memory tool redundant?*

No, the two work well together. Context awareness means that the model tracks how much of its context window remains during a conversation and manages tasks against that space. Only Claude Haiku 4.5 and Claude Sonnet 4.5 have it, and Claude Sonnet 4.5 is retired on Anthropic-operated platforms, while partner-operated platforms set their own schedules.

The memory tool pairs well with that ability for managing context transitions, the moments when work moves from one context window to the next. In a harness that compacts context or saves it to files, your prompt can ask Claude to save its progress and state to memory before the window refreshes.